A prompt change that yields no gain can be identified cleanly when the failure condition was written down beforehand. That happened in round 3 of one measured cost search on a Claude app. A round earlier, the optimizer's two tested cells had come in slightly under its predicted intervals, which it acknowledged before re-centering. The condition it then registered exposed the prompt lever's no-win. Such a condition is a falsifier, one part of requiring the optimizer to predict score and cost before it measures them.